Developers who want thinking examples for Claude Opus 5.6, along with guidance on setup and effort levels, should look at adaptive thinking on Claude Platform. Effort levels are the Claude API's cost-versus-quality settings, and they are part of how this feature is used. Do not confuse it with extended thinking, the topic that covers `budget_tokens`: Anthropic documents the two on different pages.